An administrator named Farouk can read his colleagues' prompts to Claude in Word in his observability tool, but he cannot find the answers Claude gave.

Claude for M365 sends traces to a custom OpenTelemetry collector for Claude Enterprise organizations and for direct-provider deployments on Amazon Bedrock, Google Cloud Vertex AI, Microsoft Foundry, or an LLM gateway. Reply text appears on the `agent.stream` span, the record of one model call, only when the collector is delivered by an administrator-managed settings document, such as the one Claude for Government delivers. Farouk's collector is not delivered that way, so assistant response text is not included.

With such a document, `response` holds the text blocks of Claude's reply, truncated per the attribute size cap, and `response_chars`, sent with it, gives the full length in characters. `response` is a content attribute, and the add-in includes only the content categories the administrator selected.